**My request has the code execution tool and my own `lookup_invoice` tool, yet Claude never uses mine inside its Python. What's missing?**

Most likely the `allowed_callers` field. In the Claude API's programmatic tool calling, where Claude writes code that calls your tools inside a code execution container, `allowed_callers` on a tool definition names the contexts that can call that tool. Leave it out and the tool defaults to direct calls. You need two pieces in `tools`: the `code_execution` tool, at version `code_execution_20260120` or later, and the caller value on your own tool. The model must support the feature too: `claude-opus-5-6` does, and Claude Haiku 4.5 does not.

```python
tools=[
    {"type": "code_execution_20260120", "name": "code_execution"},
    {
        "name": "lookup_invoice",
        "description": "Look up an invoice by number. Returns a JSON object.",
        "input_schema": {
            "type": "object",
            "properties": {"number": {"type": "string"}},
            "required": ["number"],
        },
        "allowed_callers": ["code_execution_20260120"],
    },
]
```